A freelance web developer named Kofi was sent a GitHub link with the note "there are good Claude Code add-ons in here." He sees folders and a readme, and he can't tell whether Claude Code can treat the repository as a catalog to install from.

What Kofi is looking for is a third-party plugin marketplace. A marketplace is a catalog of plugins, and one run by an independent author is usually a GitHub repository with this file at its root:

```
.claude-plugin/marketplace.json
```

That file defines the catalog, so finding it tells Kofi the repository is a marketplace. He can add it from a Claude Code session with `/plugin marketplace add <owner>/<repo>`. Anthropic does not review marketplaces like this one, so he should first read Claude Code's "Plugin security and trust" guidance.